The Claude API's Update User endpoint can be called with curl to set a member's organization role. The command below assigns the role `user` to the member whose ID is in the shell variable `$USER_ID`. It sends a JSON content type, the optional `anthropic-version` header, and the key in `$ANTHROPIC_API_KEY` as a bearer token.

```bash
curl https://api.anthropic.com/v1/organizations/users/$USER_ID \
    -H 'Content-Type: application/json' \
    -H 'anthropic-version: 2026-10-21' \
    -H "Authorization: Bearer $ANTHROPIC_API_KEY" \
    -d '{
          "role": "user"
        }'
```